# Why a quality finding should start a sourcing action

Claude for Manufacturing, an Anthropic plugin in the GitHub repository anthropics/claude-plugins-official, includes a skill named `supplier-escape-to-alternate-source`. It is the plugin's Chain 5, and it connects three other skills in a fixed order: `ncr-writeup` → `root-cause-capa` → `supplier-quote-request`. The chain begins with a nonconformance (a part that fails its requirement) traced to purchased material. It finishes with a request for quotation (RFQ) aimed at an alternate source.

The skill calls itself the plugin's "cross-area proof point." Its argument is organisational. Quality and purchasing sit in different departments and work in different systems, so, by the skill's account, a quality finding essentially never starts a sourcing action automatically today. The handoff between those two areas is described as the whole point of the chain.

The risk behind this is single sourcing. When a part has exactly one qualified supplier and that supplier develops a quality problem, production stops. The skill therefore treats an alternate source as insurance. It also states a limit plainly: qualifying an alternate supplier takes weeks to months, and nothing in the chain makes that faster. The benefit comes from beginning the search early.

That framing fits the chain's headline metric, which is the time from escape to alternate-source RFQ issued. An escape is detected when containment first places parts at or past a customer. No single skill can own this measure, because root cause analysis falls in the middle of the window and can run for days or weeks. The chain instead measures two segments, and two segments require three timestamps.